**Q: Can one Managed Agent have the standard agent tools and an MCP server's tools together? I'm on Ruby, and this job doesn't need web search or fetching.**

It can. The `tools` array accepts the agent toolset, `agent_toolset_20260401`, next to an `mcp_toolset` entry:

```ruby
agent = client.beta.agents.create(
  name: "GitHub Assistant",
  model: :"claude-opus-5-6",
  mcp_servers: [
    {type: "url", name: "github", url: "https://api.githubcopilot.com/mcp/"}
  ],
  tools: [
    {
      type: "agent_toolset_20260401",
      default_config: {permission_policy: {type: "auto"}},
      configs: [
        {name: "web_fetch", enabled: false},
        {name: "web_search", enabled: false}
      ]
    },
    {type: "mcp_toolset", mcp_server_name: "github"}
  ]
)
```

Within the agent toolset, `default_config` sets the default permission policy to `auto`. The `configs` list adjusts individual tools by name, and here `enabled: false` switches off both `web_fetch` and `web_search`. The second entry brings in the MCP server declared as `github`. Should a job need the web, set `enabled` to true on those web tools.